Claude Managed Agents is not eligible for HIPAA, and that status applies to all of its sub-features. Async tools, the beta sub-feature that lets an agent respond to messages while its built-in, MCP, and custom tool calls run, are therefore not eligible either. The status covers `/v1/agents`, `/v1/sessions`, and `/v1/environments`. The exception for self-hosted Managed Agents under Legacy ZDR concerns zero data retention (ZDR), which is a separate status from HIPAA.